**Q: New to this. I'd like Claude to read a GitHub issue and comment on a pull request from a Claude Code cloud session. What do I have to hook up, and where does my token end up?**

There is nothing extra to set up for those tasks. Claude Code cloud sessions include built-in GitHub tools that let Claude read issues, list pull requests, fetch diffs, and post comments. You just describe the job in your prompt, for example "read the issue about the login bug and comment on the related pull request."

These tools authenticate through the GitHub proxy, which supplies your credentials on outbound GitHub requests, using whichever GitHub authentication method you configured. Because of that, your token never enters the session's container when Claude uses the built-in tools.